A warning about a plugin that turns up when Claude Code starts, in `claude plugin list` and in `claude plugin validate` may refer to a setting that was deprecated on November 12, 2026, in version 2.1.323. The setting was deprecated rather than removed, so it continues to take effect while the warning shows. It is the plugin's `agent` setting.